`user_profiles.create` in Python and `userProfiles.create` in TypeScript are two spellings of the same Claude API SDK method, each called on the client: `client.user_profiles.create` and `client.userProfiles.create`. The method registers an end customer as a user profile and hands back a profile object. That object's `id` is what gets attached to the customer's requests so they are attributed to the customer. The call isn't idempotent, so keep the ID once you have it.

```python
profile = client.user_profiles.create(  # TypeScript: client.userProfiles.create
    name="Example Corp",
    access_type="passthrough",
    external_user_details={"reference_id": "cust-123"},
)
```